**I'm new to the Claude Compliance API and looking at the local session messages endpoint. Going by its name, I assume `MessageListResponse` holds the whole transcript. Is that right?**

No, despite the name. In the Claude Compliance API, a `MessageListResponse` object represents a single turn in a local session transcript, and that turn comes from either the user or the assistant. The endpoint in question is `GET /v1/compliance/apps/sessions/local/{local_session_id}/messages`, which reads one local session's transcript. Anthropic's documentation describes the object as "A single user or assistant turn in a local session transcript." So when you work with this type, think of one message in the conversation rather than the complete exchange.